**Submit connectors for review** is the Claude Console dialog box where you request review of sign-up from your connector, a signing in with Claude beta feature. It opens from **Submit for review** under **Connectors** on the OAuth app's **Settings** tab. Select as many as 10 connectors, each with a server that uses this app's client ID, and click **Submit for review**. Switch to your organization's default workspace beforehand, because requests from other workspaces fail.